**The 400 from Claude Managed Agents starts with `allowed_domains.0:`. What does the `.0` mean? I also thought only agent creation ran these checks.**

The prefix names the list and the zero-based position of the bad domain, so `allowed_domains.0` is the first entry in `allowed_domains`. A full message looks like this:

```
allowed_domains.0: IP addresses are not supported; provide a plain hostname like "example.com"
```

Validation isn't limited to agent creation. Managed Agents (beta header `managed-agents-2026-04-01`) validates `web_search` and `web_fetch` settings when you create or update an agent, and when you create or update a session that supplies `tools`. Format and limit violations on any of those requests are rejected with a 400 `invalid_request_error`.